Two products offer async tools, and they differ in who operates the tool loop, the cycle of receiving Claude's tool calls and returning results. On the Claude Messages API, where async tools are supported on select models like Claude Sonnet 5.5, the loop is your application's job. Async tools in Claude Managed Agents are the alternative for developers who want Anthropic to run that loop for them.